**Is Claude Mythos 5.2 just a premium tier that anyone can unlock by paying more?**

Access depended on verification, not on a higher price. Claude Mythos 5.2 (`claude-mythos-5-2`) launched on November 9, 2026, only for organizations verified through Anthropic's verification programs, such as the Cyber Verification Program. Its rates were $8 USD per MTok (million tokens) of input and $40 USD per MTok of output, the same as Claude Fable 5.2, which launched that day.

The model was built for demanding reasoning and long-horizon agentic work. A verified organization also had to account for retention: Claude Mythos 5.2 required 30-day data retention, and it wasn't available under zero data retention unless Anthropic expressly authorized that.